A thin test-mode wrapper surrounds a Claude app's entry point during an eval and mocks only the dependencies that touch production: DB writes, outbound emails and external side effects. Everything else stays real. The claude-api skill's build-eval workflow also offers an alternative, which is to hit the real prod API or endpoint with test or mock user IDs. That keeps the real code path and attributes the activity to a test account, so it is isolated and easy to clean up.